# A Conversation About Keeping Claude Fallback Attempts at Standard Speed

A new engineer inherited a service that sends Claude API requests with `speed: "fast"` and uses server-side fallback, in which the API tries another model after a refusal. She brought her questions to a colleague.

"Our config has `fallbacks: "default"`," she said. "I want every fallback attempt at standard speed. Where does that setting go?"

He explained that it has no place in that configuration. Under `"default"`, entries cannot set `speed`, so she would need to list the fallback models by name.

She asked what decides the speed in the meantime. He answered that the request and the account's access do. Because the request asks for fast speed, an attempt on a model where they have fast mode runs fast and is billed as fast. It runs at standard speed on a model where they lack fast mode, or once that model's fast mode rate limit is reached. A `speed` on a named entry overrides all of that.

"Then I'll name the models and set `speed: null`," she said.

He told her to check the beta first. With `server-side-fallback-2026-07-01`, a null means standard speed. With `server-side-fallback-2026-06-01`, a null counts as not set, so it would not hold the attempt at standard speed.

Before she left, he added a point about throughput. An attempt that is refused at fast speed and runs at standard speed is counted twice against that model's requests-per-minute limit, and her capacity estimate should include the second request.